**My test suite is tying up Claude Code. How do I push it to the background, and is Ctrl+T where I check on it afterwards?**

Press `Ctrl+B` to background running tasks, which covers both Bash commands and agents. If you run Claude Code inside tmux, press `Ctrl+B` twice.

`Ctrl+T` will not show you the backgrounded test run. That key shows or hides Claude's to-do checklist in the status area, and the checklist is separate from the background-task view. To see which shells and subagents are running, enter this command at the Claude Code prompt:

```
/tasks
```